**I created an empty second Claude organization to try Linked billing against. Is that enough for a test customer?**

You have half of it. Linked billing, in beta on the Claude API, bills requests to a customer's Claude organization, and the first run of the flow goes against a test customer: a second organization that belongs to you. Having two organizations lets you check which one actually pays for a request.

The other half is a way to pay. The test customer has to pay Anthropic directly, either through invoiced billing or with credit that can pay for these requests. An organization with neither doesn't qualify as a test customer, so arrange one of the two before you link it to your OAuth app.